**`deletion_protection` on `anthropic_beta_agent`**

`deletion_protection` is a Boolean argument of the `anthropic_beta_agent` resource in the Anthropic Terraform provider. Its default is `true`. While it is on, Terraform refuses to destroy or replace the Claude Managed Agents agent, an operation that archives the agent. Removing or replacing the agent takes two steps: set the argument to `false` and apply that change, and only then run the destroy or replacement.

```terraform
deletion_protection = false
```